**Five mistaken beliefs about tool use on the Claude API**

**"The layout of my tool results has no effect on later calls."** It can have one. When Claude calls tools one at a time although parallel calls would be better, message history formatting is the likely cause. An application that returns one `tool_result` block per turn should gather them into a single user message.

**"`disable_parallel_tool_use` can be switched on once I notice several calls."** The option has to be present on the request that returns the `tool_use` blocks. A later request cannot reach back and alter calls that Claude has already made, so an option that looks ignored was probably set too late.

**"Only the prompt text matters to the prompt cache."** Request settings matter too. If `tool_choice` differs from one request to the next, every request can miss the cache. Two fixes exist: leave `tool_choice` the same throughout, or position the `cache_control` breakpoint before the point where the requests vary.

**"Effort can be tuned turn by turn at no cost to caching."** The effort level, set in `output_config.effort`, is another setting whose variation can cause a miss on every request, and so is the thinking configuration. Both should stay constant for as long as a cached conversation lasts.

**"A longer enum makes a tool more reliable."** An enum is a schema's list of permitted values, and one that is too large is a likely reason for Claude to send values that aren't on it. Shrinking the list is one repair. Adding `input_examples` that display valid choices is the other.